**Which part keeps the transcript?**

A chat app with an agent needs something to store the conversation, something to execute tools, and something to draw messages on screen. In Anthropic's chat app quickstarts for Claude Managed Agents (beta), built with Vercel's Chat SDK, assistant-ui, and CopilotKit, drawing belongs to the framework, which displays the events it receives. Storing the transcript, running tools inside a sandbox, and streaming those events belong to the component that runs the agent loop on the server: the managed session.